**Glossary: command-line and credential terms on Claude Platform**

**`ant`.** The command name of the Anthropic CLI. Its coverage is complete at the resource level: whatever resource the API has, `ant` offers it as a subcommand.

**`ant apply`.** The `ant` command for teams whose configuration belongs in version control. Six kinds of resource can be kept as files this way: agents, environments, skills, memory stores, vaults and deployments. For that purpose it is the recommended method.

**`ant beta:sessions connect`.** An interactive session viewer that runs in the terminal. It is operated with keybindings, and it presents a prompt at which the user allows or denies a tool call. Reach for it to watch a session as a person, and reach for `ant apply` to manage definitions as files.

**Credential.** What a developer or program authenticates with. Claude Platform has three options, listed in the next three entries, and each has its own situations where it is the one to use.

**API key.** One of the three credential options.

**Interactive OAuth login.** A second option, in which authentication happens through an interactive sign-in.

**Workload Identity Federation (WIF).** The third option. The WIF reference specifies three things, defined below.

**Credential precedence order.** The ranking among credentials set out in the WIF reference. It is the thing to check when more than one credential is present.

**Profile configuration file.** A file whose schema is given in the WIF reference.

**Configuration directory.** A directory whose layout is defined in the WIF reference as well.